**Q: I treat assistant messages from the TypeScript Agent SDK as append-only in my UI. Once a message is shown, it stays. Is that safe?**

Not always, because a later message can replace earlier ones. `SDKAssistantMessage` has an optional `supersedes` field, an array of the UUIDs of earlier messages that this message replaces. When a message with `supersedes` arrives, remove the listed messages from your display.

Storing displayed messages by their `uuid` makes the removal simple:

```typescript
const displayed = new Map<string, SDKAssistantMessage>();

function render(msg: SDKAssistantMessage) {
  for (const id of msg.supersedes ?? []) {
    displayed.delete(id);
  }
  displayed.set(msg.uuid, msg);
}
```